**Tracking who joins and leaves a Zoom meeting**

A Zoom app that follows arrivals and departures needs to know who changed and in which direction. The Zoom Apps SDK supplies both in one event object: a `participants` array, where every entry has a `participantId`, a `screenName` and a `role`, and an `action` set to `'join'` or `'leave'`. That meeting event is named `onParticipantChange`.

```javascript
zoomSdk.addEventListener('onParticipantChange', (event) => {
  const { participants, action } = event;
  console.log(action, participants);
});
```